**Correcting a link that was rated too strong**

Suppose a link in your program's logic has been worrying you, yet the diagram shows it as strong. Describe what you have observed in the chat, and the note beneath that arrow can be rewritten to reflect your evidence. This kind of check matters because Claude's theory-of-change diagram, the clickable chain from inputs to impact, offers an interpretation of the program rather than a final judgment. Compare the flagged assumptions with what you already know.